**Q: Any house style for wording the Page 1 bullets in Anthropic's initiating-coverage template?**

There are three instructions. The report template of the initiating-coverage skill, in the equity-research plugin of the anthropics/financial-services repository, tells Claude to "Lead with numbers and quantification where possible", to write "vs." rather than "versus", and to "Be specific and concrete." They apply to the 3-5 sentences of explanation that follow each bullet's bold topic header on the first page of the equity research initiation report.

The template's sample bullet about Acme Health shows this quantified style. It cites "95%+ net revenue retention", a healthcare IT market "expected to reach $50bn+ by 2030", and management's indication that 70% of current revenue comes from enterprise hospital systems.